**Accepting session calls in a Python service**

When a Python service must confirm that a caller is a Claude Code session from your self-hosted environment (a Team and Enterprise public beta), it works in order. Drop any value without `sk-ant-cc-` and remove that prefix, look up the signing key, decode with the three ES algorithms, issuer `ccr` and your environment ID, then refuse any role other than `session_worker`. A runner registered directly is needed, since the default token behind a self-hosted Agent Proxy is usable only through the proxy. PyJWT supplies these steps through `PyJWKClient` and `jwt.decode`.

```python
import jwt
from jwt import PyJWKClient

jwks = PyJWKClient("https://api.anthropic.com/v1/code/.well-known/jwks.json")
EXPECTED_POOL_ID = "ccpool_..."


def creator_of(raw: str):
    if not raw.startswith("sk-ant-cc-"):
        raise ValueError("wrong prefix")
    token = raw.removeprefix("sk-ant-cc-")

    signing_key = jwks.get_signing_key_from_jwt(token)
    payload = jwt.decode(
        token,
        signing_key.key,
        algorithms=["ES256", "ES384", "ES512"],
        issuer="ccr",
        audience=EXPECTED_POOL_ID,
    )

    if payload.get("ccr:role") != "session_worker":
        raise ValueError("wrong role")
    act = payload.get("act") or {}
    return act.get("sub")
```